Claude Cowork can run an intercompany reconciliation at month-end close. Given the subledgers of two entities, it matches their balances against each other, sorts the differences it finds into categories such as timing, rounding and true breaks, and drafts journal entries (JEs) that include a memo and a support reference. Claude Academy presents this workflow as a Finance use case titled "Reconcile and draft the journal entries" and puts its length at about 10 minutes.